**Teaching an AI coding agent a specialized task**

To teach an AI coding agent a specialized job, such as building an interactive UI application for the Model Context Protocol (an MCP App), you can supply it with a folder that holds instructions and resources for that job. The agent brings the folder's contents in when they become relevant to a request. A folder of this kind is called a skill, and it works with agents that support Skills.